**Turning new one-pagers into first drafts every weekday**

Design docs often begin as a paragraph in a Slack thread or a notes file. Claude Cowork can convert such one-pagers into structured drafts on a recurring basis: each weekday at 9am, it looks in `RFCs/inbox` for new ones, runs the Engineering plugin's `/system-design` skill on each, and saves the result in a numbered folder under `RFCs/`. The feature behind this is the scheduled task, which you create either by asking Claude or through Scheduled in the sidebar.